The Routing Guardrail in `build-zoom-virtual-agent`, the Zoom Virtual Agent reference skill of the partner-built Zoom plugin for Claude (anthropics/knowledge-work-plugins), says when Claude should chain with, meaning also use, another skill of the plugin. If the user is implementing Contact Center app surfaces inside the Zoom client, Claude is told to chain with the contact-center skill (`../contact-center/SKILL.md`). If the user needs backend knowledge-base CRUD (create, read, update, delete) or automation scripts, Claude is told to chain with both the rest-api skill (`../rest-api/SKILL.md`) and the oauth skill (`../oauth/SKILL.md`).